**New Claude Tag admin here, and I'm lost. Which setting actually stops Claude from getting at our tool credentials in Slack?**

Access bundles. Claude Tag has three controls that people often confuse, and each answers a different question. Who can invoke it, meaning which people may address Claude Tag at all, is the `Who can tag Claude` row on the Claude Tag page. Where it answers, meaning which workspaces and channels respond, comes from each scope's enable switch, its `Claude Tag version`, and its guest setting; a scope is the Slack page, a workspace, or a channel. What it can touch, meaning credentials and repositories, comes from access bundles bound to scopes. Only bundles control credentials, so that is where you change them.